**From someone used to subject matching:** I've always restricted GitHub OIDC trust by the token's subject. Anthropic's example `anthropic_federation_rule` lists four claims instead. Why, and where do those IDs come from?

GitHub Actions writes the subject in more than one format, so the example for the Anthropic Terraform provider matches claims:

```hcl
match = {
  claims = {
    repository_id       = var.github_repository_id
    repository_owner_id = var.github_repository_owner_id
    ref                 = "refs/heads/main"
    event_name          = "push"
  }
}
```

This applies when a push to the repository's main branch starts a workflow run. Declare both variables as strings holding numeric IDs. The following command prints the repository's ID first and its owner's second, once you swap in your repository's full name:

```sh
gh api repos/example-org/research-agents --jq '.id, .owner.id'
```